A tester at an event-ticketing firm needs a realistic mock of the staff course data so that the profile page can be built offline, including its "nothing yet" state.

That data is the response of the Admin API's Claude Academy enrollments endpoint, available to Claude Enterprise organizations without HIPAA readiness enabled. Records, one per member per course, sit in `data`, next to a `next_page` field:

```json
{
  "data": [
    {
      "type": "academy_enrollment",
      "id": "acen_01HXYZABCDEFGH",
      "actor": {
        "type": "user_actor",
        "user_id": "user_01J3K4L5M6N7P8",
        "email_address": "sam@example.com"
      },
      "course_id": "acco_tk9do23ky8ac",
      "course_title": "Claude Code 101",
      "status": {
        "type": "completed",
        "completed_at": "2026-10-08T18:04:00Z"
      },
      "created_at": "2026-10-03T16:20:00Z",
      "updated_at": "2026-10-08T18:04:10.250000Z",
      "badge_issued_at": "2026-10-08T18:04:10Z"
    }
  ],
  "next_page": null
}
```

The `actor` identifies the member, with `user_id` and `email_address` when its type is `user_actor`. The course, a `status` object and three timestamps follow. For the empty state, the mock returns `data` with no items, which means that no enrollments count toward the organization.